**True or false: availability and data handling for Claude's text editor tool**

The text editor tool lets Claude view, create and edit files through commands sent over the Messages API. Judge each statement, then read the answer.

**1. "The tool is limited to the Claude API."**
False. It is stable on the Claude API and equally stable on Amazon Bedrock, Amazon Bedrock (bedrock-runtime), Claude Platform on AWS and Microsoft Foundry, as well as Claude Models on Google Cloud.

**2. "On Google Cloud, only the Anthropic managed form has it."**
False. The Google managed form lists it as stable too.

**3. "A project on `claude-sonnet-4-6` can use it."**
True. That model is one of six supported Claude 4-series models. The others are `claude-haiku-4-5-20251001`, `claude-opus-4-5-20251101`, `claude-opus-4-6`, `claude-opus-4-7` and `claude-opus-4-8`.

**4. "The tool is eligible for zero data retention (ZDR)."**
True, with a condition that should always travel with the statement: restrictions apply to Covered Models.

**5. "The file operations happen in the developer's environment."**
True. This is a client-side tool. Claude picks one of `view`, `str_replace`, `create` or `insert` and sends a tool use request, and the developer's code executes it.

**6. "When `claude-opus-4-8` sends `create`, the file appears without application code."**
False, for the reason given in item 5. Claude makes the request, and carrying out the command is left to the application.